**The GL Reconciler managed-agent template**

Anthropic's GitHub repository anthropics/financial-services contains, in the directory `managed-agent-cookbooks/gl-reconciler`, a template for an agent called GL Reconciler. GL stands for general ledger. Given a trade date and a set of asset classes, the agent looks for breaks, meaning places where the general ledger and the subledger disagree. It traces each break to its root cause and assembles an exception report that a controller then signs off.

The agent exists in two forms built from one source. One is the `gl-reconciler` Cowork plugin. The other is this directory, which serves as the Managed Agent cookbook: the recipe for deploying the same agent through `POST /v1/agents`.

Work begins when a steering event, a message that directs the session, supplies the trade date and the list of asset classes. Later events in the session can ask the agent to re-trace one particular break. Sample events ship with the template in `steering-examples.json`.

The agent's output stops at the report. Nothing in the GL Reconciler template writes to a system of record, so it does not post corrections to the ledger. Any ledger adjustment needs human approval, and that approval takes place outside the agent.